**We already run OpenTelemetry logging for Cowork and Claude Code. I assumed it records complete tool calls and files. Doesn't it?**

It records less than that. OpenTelemetry logging, which streams data to your OTLP collector, includes user prompts and assistant responses, subject to your content-capture settings. For tool inputs you get truncated summaries. For tool results you get metadata such as size and success, and for files you get paths.

Claude Code can go further: an optional, size-capped setting lets it also capture tool result content and file contents. For retrieving session content, Anthropic recommends the Compliance API, whose session transcript endpoints are available to Claude Enterprise organizations.